Say an application uploads a spreadsheet, lets Claude analyze it, and finishes the task. The transcript of that run persists until someone removes it. Clearing everything takes one API deletion for the session and a separate API deletion for the uploaded spreadsheet, and both can happen at any moment the developer picks. Persistence until deletion is how sessions work in the Claude Managed Agents beta, where they are stateful resources.